Letting a newcomer into a stranger's account is the risk when an app trusts its database's idea of equal email addresses, since a database can match addresses that differ. The beta Sign in with Claude flow therefore calls for two passes when it checks for an existing account. First, search without regard to case. Second, take every address that the search returns and test it in application code. Both passes use the same reference value, the `email` claim of the ID token (the signed set of facts about the user).